**I assumed `has_more` on the Claude API's models list always means "there's a next page after this one." Is that correct?**

Only when you're paging forward. In the List Models response (`GET /v1/models`), `has_more` is a boolean that tells you whether further results exist in the direction you requested.

If your request used the `after_id` cursor, a `true` value means more models follow the current page, and you can continue by sending `last_id` as the next `after_id`. If you used `before_id`, `true` means more models come before the current page, reachable by sending `first_id` as `before_id`. A `false` value means nothing remains in that direction, which makes it the stopping condition for a pagination loop.